**An onboarding dashboard that asks people to self-report**

New hires at an engineering firm tick a box in an internal onboarding portal to say they finished their Claude training. Managers doubt the ticks, and the portal's developer wants the real records. The firm is a Claude Enterprise organization.

The Admin API has them. On December 21, 2026, Claude Enterprise organizations gained the ability to read which members took which Claude Academy courses and who completed them. Claude Academy is at https://academy.claude.com. The data covers both participation and completion, so the portal can tell a started course from a finished one.

The developer calls the endpoint with an Enterprise Admin API key that has the `read:academy` scope. One exception applies: the endpoint isn't available to organizations with HIPAA readiness enabled.